# Reference card: claims for when, where and what the customer configured

This card is for developers whose OAuth authorization server parses workload authorization grants from Claude Managed Agents (beta, available by request). A grant is a short-lived JWT that an agent's access token request carries in the `assertion` parameter. Claude Tag's tokens have another format and aren't described here.

**Header**

```json
{"alg": "ES256", "typ": "oauth-wag+jwt", "kid": "key-..."}
```

**When, and which grant (set by Anthropic)**

| Claim | Meaning | Example |
| --- | --- | --- |
| `iat` | Issue time | `1796745600` |
| `nbf` | Not-before time | `1796745585` |
| `exp` | Expiry time | `1796745645` |
| `jti` | Unique ID | `K7QZ3M2XVBN4WJ5RT6YHCD2PLE` |

The current time must fall between `nbf` and `exp`. A server that also checks `iat` should allow a few seconds of clock skew.

**Where (set by Anthropic)**

| Claim | Meaning | Example |
| --- | --- | --- |
| `workspace` | ID of the workspace running the session | `wrkspc_01JwQvzr7rXLA5AGx3HKfFUJ` |
| `platform` | Originating platform | `managed_agents` |

**Customer configuration (set by the customer)**

| Claim | Meaning | Present when |
| --- | --- | --- |
| `nickname` | Agent's name, truncated to 64 characters | Not guaranteed |
| `scope` | Scope on the customer's credential | The credential has one |
| `aud_tenant` | Your identifier for the customer's account | The credential includes one |

**Parsing notes**

- All three customer-set claims can be missing from the same grant.
- If your server relies on `aud_tenant`, a grant without it must be rejected.
- `nickname` is never a basis for authorization.
- A claim that your parser doesn't recognize is ignored.